**Wrong path, unrouted name or unserved model at a Claude Code gateway**

Three things deserve a look when a minimal `/v1/messages` test of an LLM gateway for Claude Code cannot find its target: the URL path, the gateway's routing of the model name, and the provider's support for that model. The response tells you which pair to examine. Routing and provider support are the suspects when the error mentions the model by name. The path and the routing are the suspects when the result is some other `404`.